CourtListener and Descrybe are legal research connectors in the law-student plugin of Anthropic's claude-for-legal repository. CourtListener covers U.S. court opinions, PACER dockets and citation verification. Descrybe covers primary-law search, citation treatment and quoted-language verification. A citation retrieved through either one is tagged with where it came from and can be traced back. The plugin's README calls the connectors "the difference between a verified citation and a citation you have to check."